# Code walkthrough: routing project IDs to the right name lookup

Reports by project in the Usage and Cost Analytics API (beta, header `analytics-usage-cost-2026-08-24`) identify projects by ID. The prefix of the ID decides which call can supply a name. This Python helper makes that choice:

```python
def lookup_for(project_id):
    if project_id.startswith("chan_"):
        return "Get Project Usage"
    if project_id.startswith("claude_proj_"):
        return "Get Chat Project Usage"
    return None
```

**The `chan_` branch.** These IDs belong with Get Project Usage, not Get Chat Project Usage. The `project_name` field is `null`, which Python shows as `None`, when the project is private, deleted, or has no name. Some of these IDs might never match a name, so display the ID as a fallback:

```python
def label(project_id, project_name):
    return project_name or project_id
```

**The `claude_proj_` branch.** Get Chat Project Usage skips any project with no chat activity between `starting_date` and `ending_date`. If the project had chat activity at another time, a wider range can bring its name back. The earliest possible start is January 1, 2026.

**Repeated labels.** Once names are attached, a project can appear several times, which is expected. Compare IDs and tag values before merging anything:

- Matching ID and matching value: the request set `time_bucket_width` or grouped by another dimension, so each period or combination has a row.
- Matching ID and different values: the tag value was set, changed, or removed during the range, and each value with usage or cost has a row.
- Different IDs: the project was upgraded, so reports can list it under a `claude_proj_` ID and a `chan_` ID. Each ID goes through its own branch of `lookup_for`.